The response of Create User Profile, the Claude API's beta `POST /v1/user_profiles` endpoint, has twelve top-level fields in Anthropic's example, which is sent with no user-profiles beta header. They are `id`, `access_type`, `created_at`, `enforcement_actions`, `enforcement_status`, `external_user_details`, `metadata`, `name`, `policy_attestations`, `programs`, `type` and `updated_at`. Older beta headers change the shape: under `user-profiles-2026-09-04` and earlier, `enforcement_status` is absent and `trust_grants` is served in place of `programs`.